**Decision guide: which entry format belongs in the On-Call Kit's `lessons.md`?**

The incident log template in Anthropic's On-Call Kit (anthropics/oncall-kit, `templates/lessons.md`) offers three entry formats. The questions below pick among them.

**Was an incident resolved, or did a hypothesis die?** Use the incident entry, which is the default. Its fourth field holds the reusable lesson, which the template calls the reason the file exists.

```
## {{date}} · {{one-line title}} · #{{failure-class-tag}} · {{INC-nnn or thread link}}
- What happened: {{one fresh-reader sentence}}
- Root cause: {{mechanism, with evidence link}}
- Fix: {{what resolved it, who decided}}
- Gotcha / rule: {{the reusable lesson — the reason this file exists}}
```

**Did an investigation run long or end inconclusively, with a trail worth keeping?** Use the investigation entry. It exists so that no future session re-walks the same dead ends. It opens with a heading and a table in which every check is marked ✅ or ❌ and linked:

```
## {{date}} · Investigation: {{what}} · #{{tag}} · {{thread link}}
| step | result |
|---|---|
| {{check run}} | {{✅/❌ + link}} |
```

Four fields follow the table: Checked out on paper, Could not verify, Rabbit holes eliminated, and Confidence.

**Did a tool or the environment surprise you, without any incident?** Use the GOTCHA one-liner. It has no heading and no fields, only a date and one line holding both the surprise and the rule that follows from it:

```
- GOTCHA ({{date}}): {{the surprise, and the rule it implies — one line}}
```

The formats record different things. An incident entry has fields for a root cause and a fix, an investigation entry has fields for what was and wasn't verified, and a GOTCHA fits on a single line.